Choosing an effort level for Claude's adaptive thinking on Claude Platform starts with the behavior you want. For minimal thinking, skipped where speed matters most, pick `low`. A moderate amount, which may be omitted on routine questions, comes from `medium`. Reasoning on most requests that benefit, and in depth on complex ones, is `high`. Long exploration that needs readier and deeper thinking than that calls for `xhigh`. The readiest and deepest thinking, whose length is capped by nothing except `max_tokens`, is `max`.